# Briefing: Full Protocol Mode

**What it is.** Full Protocol is the longer of the two modes in the clinical-trial-protocol-skill, which Anthropic publishes in its anthropics/life-sciences GitHub repository. The skill generates clinical trial protocols for medical devices or drugs.

**What it does.** The mode takes the user through Steps 0-5 one after another. It covers everything in Research Only mode, the shorter option for researching similar trials and FDA guidance, and goes on to generate all protocol sections. A pause follows Step 4, giving the user a chance to review the draft protocol. The final protocol document is generated when the user is ready.

**What guides the content.** Templates live in the skill's `assets/` directory, where every `.md` file is treated as a reference for protocol structure and content guidance. Detection of the available templates is automatic, and the skill uses them dynamically.

**What must be installed.** Statistical sample size calculations depend on scipy >= 1.11.0, which handles statistical calculations, and numpy >= 1.24.0, which handles numerical operations. SKILL.md marks these as required for Step 2. One command installs them:

```bash
pip install -r requirements.txt
```

**What happens after an interruption.** Restarting the skill resumes the work automatically from the last step completed. If the file `waypoints/intervention_metadata.json` is present at startup, the welcome message identifies the protocol in progress by intervention name, says whether it is a device or a drug, lists the completed steps and shows the next one.